Each placeholder in an ai-governance-legal practice profile should reflect a deliberate choice by the user to skip, never a question that simply scrolled past. To ensure this, open items are shown to the user ahead of writing the configuration, covering both skipped questions and placeholder answers, with a choice to complete them now or leave them. The ban on silent gaps and this final check are instructions to Claude in `cold-start-interview`, the plugin's setup skill in Anthropic's claude-for-legal repository.